**Inherited a server. What should I inspect before trusting risk detection on it?**

*The previous owner of our self-hosted Claude Managed Agents install left few notes. I can see a Risk detection page in the UI, so I assume we're covered?*

Seeing the page doesn't prove that checks work. Risk detection, which reviews agent sessions and flags risky ones, depends on four things about the server:

- **Authorization:** the feature isn't available if you use your own authorization service.
- **Tenancy:** it isn't available on a server set up for several tenants.
- **Workspaces:** it isn't available on a server set to reject calls with no workspace.
- **Provider:** if `inference.provider` is `gateway`, the **Risk detection** page appears, but every check fails immediately.

The last case is the one that the UI can hide from you, so read the value of `inference.provider` directly.